**After topping up a Managed Agents budget, do I have to nudge the session?**

*It stopped with `budget_reached` at a budget of "500". I'd like to know what happens once I change that number.*

No nudge is needed. In Claude Managed Agents (beta), the paused work resumes automatically when the new budget is higher than the list cost already consumed, or when you remove the budget. The amount is in cents, so your "500" was $5.

On resuming, the session emits one `workflow_run.status_running` event for every workflow run that the budget had paused, which lets you see what restarted. Expect no such restart for a run that was paused by an interrupt: changing or removing the budget leaves that run paused.